During a call, one customer contact told Nadia, an account manager, that she would argue for the purchase internally. Nadia wants that marked on the contact, and she wants colleagues to find a summary on the account.

Besides per-attendee activities, the call-prep skill in the Common Room plugin for Claude proposes two further updates. The first is one note on the organization, holding the summary, objections, and next steps with owners and dates. The second is role tags such as "Champion".

Tags follow three steps. Claude looks up existing tags with `commonroom_list_objects` (objectType Tag) and reuses them. If the tag is missing, it creates one with `commonroom_create_object` (objectType Tag, entityType contact). It then applies the tags with `commonroom_update_object`. The proposal table shows the attendee, the tag and the evidence, and nothing is written until Nadia approves.